**When Sonnet 4.6 and claude.ai MCP connectors reached Claude Code**

Using claude.ai MCP connectors from within Claude Code became supported in version 2.1.46. Support for the model Claude Sonnet 4.6 came one version earlier. Anyone tracing when these two capabilities appeared in the Claude Code changelog finds the model under 2.1.45 and the connectors under 2.1.46.